**My parser only reads `text` blocks. Can that make me miss things with async tools?**

Yes. On the Claude Messages API, Claude's text doesn't always reach you as a `text` block. On some models, what Claude writes before a tool call can come back as a `thinking` block, and at the default `thinking.display` on those models, the block is empty. Calls to `wait`, the tool that Claude uses when it has nothing else to do until a result arrives, are included. Suppose a test run finishes while a build continues. Claude can report the test outcome and then call `wait` for the build, which makes the report text before a tool call. If users must see such reports, give Claude a tool that sends the user a message.